The test run has just ended, and a consultant wants to look over the outcome with a client who would rather not read terminal text. She ran the Promptfoo evaluation from the Retrieval Augmented Generation (RAG) cookbook in Anthropic's claude-cookbooks repository, and the results are available in three places.

The first is the terminal, which prints the results for each row in the dataset when the evaluation is complete. The second is the Promptfoo UI viewer, which shows the outputs after she runs:

```
npx promptfoo@latest view
```

The third is an output file. Promptfoo can output results in many formats, and the cookbook's commands write JSON files with `--output`: `../data/end_to_end_results.json` for the end-to-end evaluation and `../data/retrieval_results.json` for the retrieval evaluation. For the client meeting, she opens the viewer.